**Our process values live in Timebase Historian. How do I hook a whole run of those tags up to my Atlas model?**

Use `bind-historian-tags`, a component of the Timebase Atlas plugin on the Claude marketplace. Its job is to bind Timebase Atlas properties to Timebase Historian tags. The listing describes the work in steps: it finds the tags, matches them to instances and properties in the Atlas model, and works out the binding paths for a whole series. It also checks the property ranges and pins. Timebase Atlas is described by its listing as a knowledge graph for industrial data.